# How to run a status update on an international expansion

These steps cover the `expansion-update` skill in the employment-legal plugin from Anthropic's claude-for-legal repository. The skill works on an expansion tracker, the file that records the items in a country's expansion project.

**1. Invoke the skill with a country name.**

```
/employment-legal:expansion-update Germany
```

The country can be left off. In that case the skill asks which country is meant if multiple trackers exist.

```
/employment-legal:expansion-update
```

**2. Read the snapshot.** The skill directs Claude to read the tracker and display where things stand before anything changes. The snapshot gives the date of the last update, the number of items that are Open, In progress, Done and Blocked, and a short list of next priorities with an owner beside each. The priorities are the open items with the earliest due dates or the highest dependency.

**3. Report everything in one reply.** Claude is told to ask a single question about which items have moved since the last session, and not to go through the items one by one. A short note per change is the expected style, such as "outside counsel engaged — call scheduled for Thursday". The same reply can add new items or change due dates.

**4. Check the confirmation.** The run ends with Claude writing the updated tracker and reporting how many items were closed, how many remain open and which open item comes next:

```
Tracker updated — [N] items closed, [N] still open.
Next priority: [top open item].
```